**Q: On our Claude for Government Readiness page there's a group called "Also review". I take it those are optional tips, and only the top item matters?**

They deserve a look, especially if your members can't use Claude. On the organization Readiness page, the first unfinished required step is the one that explains why it is blocked and offers either a fix button or the name of whoever it is waiting on. The other unfinished steps are collected under **Also review**, and each one comes with its reason.

So these are steps that are still unfinished, not general tips. When members report that Claude isn't working for them, read the first unfinished required step and then go through the **Also review** entries as well.